A developer who wants a script to see the numbers displayed on the Claude Console's Rate limits page can request them over an API. The same interface covers both organization and workspace limits, and it lets code apply or remove the limits on a workspace. These capabilities belong to the Rate Limits API, which Anthropic provides as part of the Claude Admin API.